A connect token is what admits a tunnel client, meaning a pod or host running the tunnel stack, to a Claude Enterprise MCP tunnel so that it can receive the tunnel's requests. An Owner selects a lifetime of 90, 180, or 365 days for it. Requests fail after the token expires. The upkeep has two parts: an Owner creates a new connect token, and you replace the old one with it.